Every photo of a fuel receipt that drivers upload to a fleet-expense app needs its date, vendor and total pulled out, thousands of times a day. The same app has a chat panel where managers ask why a depot's spending jumped. The developer sends both jobs to one model and suspects that neither is well served.

Two Claude models map onto the two jobs. Claude Haiku 5.5 (`claude-haiku-5-5`) is meant for high-volume, latency-sensitive tasks, with classification, extraction and routing as typical examples. Pulling fields from receipts is extraction at volume, so it belongs there.

Claude Sonnet 5.6 (`claude-sonnet-5-6`) offers the best combination of speed and intelligence. That suits the manager chat, where an answer takes some analysis and a person is waiting to read it.